Some turns of a genealogy site's family-tree agent fail, and the trouble began when the relay team switched on a rule that tags two spots in each request for caching. The agent runs on a self-hosted Claude Managed Agents server that sends its model calls through that relay, a model gateway.

Those tags are `cache_control` breakpoints, and the number that a gateway may add depends on the server's `inference.provider` setting:

- **Default provider (`anthropic`, with `ANTHROPIC_BASE_URL` pointing at the gateway):** the gateway adds none.
- **`gateway` provider:** the gateway adds at most one.

A gateway that adds more than its limit can make some turns fail. Two breakpoints exceed both limits. The developer checks which provider the server uses, then asks the relay team to turn the rule off for the default provider or cut it to a single breakpoint for `gateway`.